**Q: Refreshing a Sign in with Claude token gives `invalid_grant`. What now?**

Treat the user as signed out of your app, and send them through sign-in again with offline access. Offline access is the approval that lets your app keep its access and get new ID tokens without another sign-in. Include it in the new sign-in, because a sign-in without offline access makes no sign-in connection, the lasting link between your app and the user's Claude account.

One caution applies if your app keeps tokens on each device: let the user start that sign-in, since it ends their tokens on other devices. Store only the user's newest refresh token afterward. Sign in with Claude is a beta service, so this behavior can change during the beta.